Permission rules in Claude Code are not applied when the `settings.json` files fail to parse, and a user needs to be told when that happens. For VS Code, version 2.1.94 of April 7, 2026 supplied the signal: a parse failure in those files brought up a warning banner.